Capability-based organization groups the agents of a Claude Code plugin by specific capabilities. The `component-patterns.md` reference in Anthropic's plugin-structure skill suggests it for technology-specific agents, for a focus on domain expertise, and for automatic agent selection. Its example covers Python, TypeScript, API design and database work, with one file for each:

```
agents/python-expert.md
agents/typescript-expert.md
agents/api-specialist.md
agents/database-specialist.md
```